Five dollars is the spending cap on the `Weekly field digest` deployment in the Field monitor quickstart, though the file shows the figure as `"500"`. The reason is the unit: Claude Managed Agents counts budget amounts in cents. The amount and its currency, `USD`, are nested under `max_list_cost`, which sits beside `type: limit` in the `budget` block.

```yaml
budget:
  type: limit
  max_list_cost:
    currency: USD
    amount: "500"
```